**Why does `$message->content[0]->text` throw?**

*This line worked for weeks in my PHP app, then began throwing once I turned on extended thinking. Isn't the first item always the answer text?*

It isn't. In the Anthropic PHP SDK, `$message->content` is an array of polymorphic blocks, meaning its elements can be of different classes: `TextBlock`, `ToolUseBlock` or `ThinkingBlock`. Reading `->text` on `content[0]` throws whenever that first element is something other than a `TextBlock`.

Extended thinking is a case that triggers this, because a `ThinkingBlock` can then sit at index 0 ahead of the text. Your code had been relying on position. Check each block's type before touching `->text`, for example with `$block->type === 'text'` inside a loop over the array.